**A shared tool that should be ready the moment Excel opens**

An accounting manager doesn't want her clerks clicking through a login to use the ledger lookup tool in Claude for Excel. The company deploys the add-in through Google Cloud Vertex AI, and the tool is a remote MCP server protected by one shared key.

Her administrator can list it in `mcp_servers`, the connector list that the Claude Office add-ins use on third-party platforms, with OAuth sign-in turned off:

```json
{
  "url": "https://tools.example.com/mcp",
  "label": "Internal tools",
  "headers": { "X-Api-Key": "sk-tools-xxxxx" },
  "discover": false
}
```

Under `discover: false`, the add-in connects as soon as it loads and sends only the configured `headers`. Clerks see no "Connect" button. If the connection doesn't succeed, the "Connectors" menu displays "Connection failed" together with a retry button. `false` is also the default for any entry that has `headers`.